**Questions and answers on how the prior-auth rubric reaches a recommendation**

*What is the rubric?* It is the file `references/rubric.md` of the Prior Authorization Review Skill, a Claude Code skill in Anthropic's anthropics/healthcare repository that drafts recommendations on prior authorization requests for health insurance payers. The answers below describe its default policy, Lenient Mode.

*In what order are the checks made?* The rubric says to follow a fixed order of three steps. Provider verification comes first, code validation (covering CPT/HCPCS and ICD-10 codes) comes second, and evaluation of medical necessity criteria comes third.

*What has to be true for APPROVE?* All required criteria must be rated MET. No other row of the decision table produces APPROVE, and the stated reason for this row is that clinical evidence supports medical necessity.

*What happens when no coverage policy can be found?* The table gives two options here, PENDING or continue, and notes that manual policy research may be needed.

*Can a pended request later be approved?* Yes. In Subskill 2, where users override recommendations, a change from PENDING to APPROVE is allowed if sufficient documentation was received.

*Can a user deny a request that the skill did not recommend denying?* The override rules permit it. Changing PENDING to DENY needs clinical justification, and changing APPROVE to DENY requires justification.

*Can an approval be pulled back to pending?* APPROVE to PENDING is also an allowed override, provided that it is justified.

*Are the recommendations final?* No. The README labels them draft recommendations only, subject to review and confirmation by appropriate professionals.